A law school clinic director wants the clinic's case overviews to use the school's purple, a web-hosted typeface and bars that grow as the page loads. Her students sometimes open these pages without a network connection.

The "Keep it boring" rules of the dashboard template in Anthropic's claude-for-legal repository exclude all three ideas. The color palette is red, orange, yellow and green for severity, gray for neutral, and blue for status. The template adds, "Nothing else," which leaves no room for purple.

It also says no animations, no frameworks and no external fonts. The stated reason matches her students' situation: "A dashboard that breaks offline is a dashboard that breaks." A clinic dashboard that follows the Claude for Legal template uses those six colors, stays still, and loads no framework or font from elsewhere.